Dev, a build engineer, starts Claude Code from a terminal with a heavily customized environment and sees a warning that the transcript, the saved record of the conversation, isn't being kept. He wants to know what switched it off.

Claude Code names the reason in the warning itself, and two wordings point at the environment:

```
Transcript saving is off — CLAUDE_CODE_SKIP_PROMPT_HISTORY is set
Transcript saving is off — inherited CLAUDE_CODE_CHILD_SESSION marker
```

The first appears when the `CLAUDE_CODE_SKIP_PROMPT_HISTORY` variable is set. The second appears when the session inherits a `CLAUDE_CODE_CHILD_SESSION` marker. Either condition makes Claude Code turn transcript saving off. Dev reads the text after the dash to learn which of the two applies to his session; his warning names `CLAUDE_CODE_SKIP_PROMPT_HISTORY`, so that is the variable he looks for in his setup.